A public library's software calls the Claude API for three jobs: answering patrons in a chat window, tagging new acquisitions overnight, and drafting monthly reading lists that staff open whenever they find time. The developer would trade speed for a lower bill wherever nobody would notice.

Batch processing fits, since it lowers cost and adds latency. Its savings ceiling, the most it could save, is 50% of the spend on standard-tier traffic that no one is waiting on. Patron chat is excluded because a person is waiting. The overnight tagging already runs as batch, so it is excluded too. That leaves half of what the reading lists cost at the standard tier. Before computing the figure, he should confirm the batch discount on the Pricing page and check that the platform he deploys on supports batch, since first-party availability cannot be assumed for platforms such as Bedrock, Vertex or Foundry.